An organization owner who signs in to the Claude for Government web portal starts in the organization admin area, not on their personal account pages. When that owner wants to check their own account details, usage limits, or active sessions, the route is in the page footer. Selecting the link labeled **Switch to user view** opens the owner's own account pages whenever they are needed.